**Q: What's the actual harm if my MCP server takes an access token that was issued for one of our other services? It's still a real token.**

Being genuine doesn't make a token safe to accept. The Model Context Protocol (MCP) authorization specification, version 2026-07-28, warns that when an MCP server accepts tokens issued for other resources, an attacker can gain unauthorized access to that server or compromise it in other ways. For that reason MCP servers MUST accept only tokens specifically intended for themselves. A token minted for your other service names a different resource, so your MCP server has to turn it away. Check that each access token was issued specifically for your MCP server before you process the request.